**Planning for 30-day sign-ins on SSH remote machines**

Admins of an organization that uses Claude Desktop SSH sessions with Claude accounts should assume that each sign-in can last up to 30 days. The reason is limited visibility: only some plans and organizations get the sign-in that Desktop makes on a remote machine, and an admin can't produce a list of which members have it. An admin looking for a switch that disables only that sign-in won't find one, since no setting turns off just the Claude Code sign-in for remote machines.